**`user.tool_result` versus `agent.tool_result` (Managed Agents, Amazon Bedrock, beta)**

`user.tool_result` is the event that normally records the result of a tool call that goes to the sandbox in a Managed Agents session on Amazon Bedrock. It is used in place of `agent.tool_result`, and this stays true even when the sandbox does not start or stops answering. Clients cannot send either of the two events. Because a built-in tool call can end in either type, code that reads List Events output needs to handle both.